The legal-clinic cold-start interview, run by the cold-start-interview skill in Anthropic's claude-for-legal repository, gathers a set of seed documents from the supervising professor while setting up a law school clinic. Its list has five entries: the clinic handbook, filing guides, local court rules, the intake form or forms, and one scrubbed example file.